**I was going to write synthetic prompts and eyeball Claude's answers to decide which setup is worth the money. Good enough?**

Real tasks with objective checks are the better starting point. Pull a few tasks from your production logs and weight them the way real traffic is weighted, so the mix resembles what your Claude workload actually handles.

Give each task an outcome check, meaning a concrete test of whether the job got done. For a coding task that might be the tests passing, for support work a closed ticket, and for a data job a correct row count. Then record cost per task right beside the score. With both numbers for every run, you can compare Claude models and effort levels on cost and quality together.